**Q: When does the grant-rfp-writer skill get around to asking whether we can win?**

Last. In the go/no-go reference of this skill from Anthropic's Small Business plugin, the fit-and-odds check is reached only if eligibility, mandatory qualifications, compliance mechanics and capacity to deliver have all passed. It then weighs five factors:

- **Incumbent:** whether one exists and whether the customer is happy. A recompete against a satisfied incumbent is usually a no.
- **Scope alignment:** how much is core work versus a stretch.
- **Competition:** set-aside pools are smaller, while open competitions can draw hundreds.
- **Cost to bid:** preparation hours, honestly counted.
- **Award size against effort:** for example, a USD 40k grant with a 60-page application and quarterly reporting may not be worth it.